How much will it cost to turn a homeowners' association meeting into minutes? The developer of a minutes-writing service attaches the transcript plus years of past minutes as background, and measured a typical prompt at 85K tokens on Claude Haiku 4.5.

On Claude Haiku 5.5, the price per million tokens (MTok) depends on prompt length:

| Prompt size | Input / output per MTok |
|---|---|
| 100K tokens or fewer | $0.10 / $0.50 |
| More than 100K tokens | $0.50 / $2.50 |

The upper tier is five times the lower one. The old measurement is also misleading, because Claude Haiku 5.5 has a newer tokenizer that counts the same text as about 30% more tokens. The 85K prompt becomes roughly 110K and lands in the upper tier. Dropping enough old minutes to reach 100K tokens or fewer, as counted by Claude Haiku 5.5, gets the lower price.